**We're upgrading to a different Claude model, and my migration script "cleans" saved conversations first. Does thinking need cleaning?**

Leave it alone in both directions. Thinking blocks written by the earlier model should be sent as they are. The Claude API drops whichever ones the new model can't read and charges nothing for them. Removing them in your script saves no money on those blocks and also costs you a fallback credit.

Conversations with gaps need no repair either. With adaptive thinking, an assistant message that contains no thinking block is valid, and that covers history produced by a model or a setting that didn't think. Your script has nothing to strip and nothing to insert.